# Why skill scanning rewrites text in Claude Desktop on 3P

Skill scanning in Claude Desktop on third-party (3P) has a model read a skill that a user saves and look for signs that it is malicious. From Claude Desktop 20.10192.0, uploaded plugins are scanned as well. The design faces a gap between two readers of the same file. The model that runs the scan doesn't see some characters, while a program that runs the file acts on every one of them.

Claude Desktop narrows this gap by removing or replacing those characters before it sends the text to the model, and then saving that same text. For a skill or plugin with the result **Pass** or **Caution**, the stored text files therefore differ from what the user supplied. Typical edits are the conversion of Windows line endings to Unix ones, the replacement of curly quotes and no-break spaces, and the removal of most invisible and control characters. The edits happen silently for users and administrators alike, and no original is retained.

The rewriting has boundaries. File names stay as they were. Files that the scan skips, such as PNG and JPEG images and PDFs, aren't touched. A skill or plugin that was saved before scanning was turned on stays as it is until the user saves it again.

Even with matching text, a program can still read a file differently from the model. A pass says only that the scan found no sign that the skill or plugin is malicious, and it doesn't guarantee that the skill or plugin is safe.